"I can see the request arriving, but which part is what the person typed, and where do I send the answer?" asks Mei, a logistics analyst writing her first Zoom Team Chat bot.

She is looking at a `bot_notification` payload, the data Zoom posts when a user messages the bot. The webhook guide in the partner-built Zoom plugin, in Anthropic's knowledge-work-plugins repository, names three key fields. `cmd` is the user's input after the slash command, `toJid` is where to send the response (a channel or a direct message), and `accountId` is the account identifier. The payload also includes `robotJid`, `userJid`, `userName`, `channelName` and `timestamp`.

```javascript
{
  "event": "bot_notification",
  "payload": {
    "accountId": "...",
    "toJid": "channel@conference.xmpp.zoom.us",
    "robotJid": "bot@xmpp.zoom.us",
    "userJid": "user@xmpp.zoom.us",
    "cmd": "user's input text",
    "userName": "John Doe",
    "channelName": "Marketing",
    "timestamp": 1234567890
  }
}
```

Mei reads `cmd` for the question and replies to `toJid`.